**It's our bucket in our cloud account. If we can repair it ourselves, is there any reason to involve Anthropic?**

Yes, twice. When a customer-owned storage bucket's `status.healthy` field in the Claude Admin API is `false`, tell your Anthropic account team at once, because Sealed Safety Data that doesn't reach the bucket might be lost. One report per failure is enough. You don't need to repeat it each day the flag stays `false`.

Contact them again when `status.healthy` is `true` after the failure. They can then confirm whether Anthropic needs to recover data from the time the bucket failed.

You read the flag with `GET /v1/organizations/external_storage/{external_storage_id}` and the `anthropic-beta: efs-2026-10-01` header, typically after an `external_storage.failed` or `external_storage.recovered` organization webhook event (beta).